Raw scores bounded at 1 and shown as % (n/N), or raw scores bounded at 10 and shown as mean±sd: a hillclimb eval report offers both without any explicit `scale`, the field for a score range's upper bound. Which one a criterion gets depends on its `Metric` entry in the hillclimb/v2 `state.json`. The percentage form comes from setting `kind` to `"binary"`, and the mean±sd form from `"float"`.

```json
{ "id": "depth", "kind": "float" }
```

The metric above reads as mean±sd with a `scale` of 10.